**How to get started with Workload Authorization Grant, by product**

Workload Authorization Grant (WAG) is an OAuth-based open standard through which an organization gives each agent its own short-lived credential. Anthropic's changelog announced its beta availability on December 8, 2026. The first step depends on which product the agents run in, because the two supported products were at different beta stages on that date.

**For agents in Claude Tag**

WAG is in public beta for Claude Tag, and setup starts in the admin settings.

1. Identify the organization's OAuth authorization server, which is what gets connected to Claude Tag.
2. In Claude Tag, go to Admin settings > Claude Tag > Federated agent access.
3. Connect the OAuth authorization server there.

**For agents in Claude Managed Agents**

The beta for Claude Managed Agents is private. An organization that wants WAG for this product has to request access.

**What the organization gains**

Anthropic describes two things that become possible once agents carry individual credentials. Each agent can be traced across the organization's systems, since no two agents depend on the same key. One agent can also be cut off by itself, and doing so does not involve replacing a shared key.